`kubectl rollout restart` and `kubectl rollout status` finish a settings change for self-hosted Claude Managed Agents on Kubernetes, once `helm upgrade` has run:

```bash
kubectl -n cma-server rollout restart deployment -l anthropic.com/role=server
kubectl -n cma-server rollout status deployment -l anthropic.com/role=server --timeout=5m
```

The first command restarts the servers, and the second reports the result. Any failure needs an immediate fix. When the new servers can't start, the old servers hold on to the previous settings only until their own next restart.